A team that wants GitHub pull requests reviewed automatically, with findings left as inline comments and nobody running a command, needs something other than Claude Code's `claude ultrareview`. That subcommand, part of the research preview ultrareview feature, is launched from the CLI. The option that connects to the repository directly and removes the CLI step is Code Review.